**What the `drop_block_probe.py` self-test sends**

The self-test of `drop_block_probe.py`, the Python probe for preserved thinking on the Claude API, makes three short requests: one mint and two replays. The mint is a one-turn conversation that produces a signed thinking block. The first replay returns that block unedited as turn two. The second replay returns it with the first user message edited, which should fail the check that binds a block to its preceding conversation on models such as Claude Fable 5.2. Each of the three requests is billed at the target model's normal rates.

```text
python3 shared/preserved-thinking-migration/drop_block_probe.py --self-test --model <the target model id> --yes
```